**We run the Claude Code VS Code extension through Amazon Bedrock. `/usage` has no plan limit bars. Is it broken?**

It's working as intended. The `/usage` dialog, opened by typing `/usage` in the chat panel's prompt box, changes with how you signed in. For sign-ins without plan limits, such as an API key or a third-party provider, it reports the current session's cost and token usage. Amazon Bedrock is a third-party provider, as are Google Cloud's Agent Platform and Microsoft Foundry.

Plan usage bars need a claude.ai account, so they aren't available on a third-party provider. You see the bars, and the breakdown of what counts against plan limits, when you sign in with a claude.ai subscription.